**Streaming a thread's events in the Claude API**

Receiving a session thread's events as a stream, instead of listing them through the `/events` path, calls for a different URL in the Claude API's beta sessions API. The client issues a GET with the session ID and thread ID in the path and `stream` as the last segment:

```http
GET /v1/sessions/{session_id}/threads/{thread_id}/stream
```

The endpoint is called Stream Session Thread Events.